`inline` is the JWKS source for federation issuers that Anthropic cannot reach over the public internet, a private Kubernetes cluster being the typical example. Instead of having Anthropic fetch the public keys, you upload the key set used to verify JWT signatures in Workload Identity Federation for the Claude API. With `inline`, and likewise with `explicit_url`, Anthropic treats `issuer_url` as a string to compare. It may therefore reference an internal hostname.